**Q: Why can't my compiler find an `anthropic.ModelClaude` constant for the newest Claude model? Does that mean Go can't use it yet?**

A missing constant doesn't block you. The Claude API Go SDK ships typed `anthropic.ModelClaude*` constants, but they lag model launches, so the release you have may define them only for previous-generation models. Go can still call the new model, because the string id works for every model on every SDK version:

```go
Model: "claude-sonnet-5-6",
```

Don't fall back to an older model just because it happens to have a constant; the presence of a constant is no reason to choose a model. To learn whether a constant exists for a current model, check the SDK release notes before writing code that assumes it.